**We deploy the Claude Enterprise MCP tunnel with the Helm chart and have its egress policy enabled. Anything extra when adding a server?**

Yes. Besides adding its route, list the new MCP server in `networkPolicy.egress.mcpServers`. That is a top-level chart value, so it does not sit under `gateway.config` with the routes and proxy settings.

Look at the list's current state before editing. While it is empty, a default rule allows all pods in the release's namespace. Adding the first entry ends that rule. So when the new server would be your first entry, add your other servers in the same edit, since the default rule will no longer cover them. This step applies when the chart's egress policy is on.